**The `expired` limit on a fallback credit token**

The reason `expired` marks the end of a fallback credit token's life. Fallback credit is a Claude Platform beta that lets a refused request be retried on another model without paying to cache the conversation twice. The token, `stop_details.fallback_credit_token`, lasts 5 minutes counted from the refusal. A retry past that point gets a 400 error or `expired`, and redemption is no longer possible. Until then, the token accepts any number of redemptions. The exception is a token from a message thread, which has 1 use.